# Worked Example: Two Features, Two Claude Architectures

A team building a travel product with Claude plans two features and must choose an architecture for each. The options are a workflow, which is a predefined series of calls to Claude, and an agent, in which Claude is given basic tools and plans their use.

## Feature 1: Itinerary summaries

Each booking produces a short summary from the same three inputs: dates, destination, and reservations. The team weighs the downsides of a workflow. It is far less flexible than an agent because it is dedicated to specific types of tasks, and it generally constrains the user experience because its exact inputs have to be known. Neither limit hurts here, since the task never varies and the inputs are already on hand. The team picks a workflow and gains the predictability and reliability that most production applications need.

## Feature 2: Open-ended trip help

Users type requests such as "my plans changed, sort out the rest of my week." Nobody can predetermine the exact solution path, which is the scenario where an agent's flexibility is useful. An agent can create its own inputs from the user's query, and when the request leaves something out, it can ask for more input.

The team picks an agent and records the cost. They often will not know what series of steps the agent will execute, so instrumenting, testing, and evaluating this feature will be more challenging than for the summaries. They also note that agents have a lower successful task completion rate than workflows.